Enterprise Frontier Safeguards (EFS) availability narrows once a company has a Business Associate Agreement (BAA) with Anthropic. With a BAA, the beta is not currently offered on Amazon Bedrock or on Claude Models on Google Cloud (Google managed). This matters for HIPAA readiness, which can't be had without a BAA. A customer already using EFS on either of those platforms should ask its Anthropic account team before turning HIPAA readiness on.